**I'm writing test cases for our Claude family-health bot. One test is just "How much cough syrup for my son?" with nothing else about him. What reply should I expect with the dosing prompt in place?**

Expect a follow-up question asking for both the boy's age and his weight. Every model's medication dosing block (the `<medical_guidance>` system prompt snippet that has Claude take a child's over-the-counter dose from the product's label) includes this rule. The Claude Sonnet 4.6 and Claude Haiku 4.5 blocks phrase it as:

```text
If neither the child's age nor weight is given, Claude asks for both.
```

The other blocks, including those for Claude Sonnet 5.6 and Claude Haiku 5.5, give the same instruction. The stated trigger is that neither value was provided, which matches your test message.